**Turning screens into code and exporting assets**

Screens and components can be generated as code with Claude, and design assets can be organized and exported in the same setup. These claims come from the Sketch listing on the Claude marketplace, which phrases them as "Organize and export assets" and "Generate screens and components as code". What provides both abilities is Sketch's MCP server, running locally on the user's device with any open document.